Diego writes backend code on a Windows PC, working inside WSL, where he manages Linux Node versions with nvm. Node is also installed on the Windows side. When he starts Claude Code from his WSL shell, he discovers that `claude` is running on the Windows copy of Node rather than the Linux one he chose.

The cause is that the Windows PATH leaks into WSL and overrides nvm. PATH is the ordered list of directories that the shell searches for programs, so the remedy is to put the Linux node at the front of it. Diego adds this line to `~/.bashrc`:

```bash
export PATH="$HOME/.nvm/versions/node/$(nvm current)/bin:$PATH"
```

The nvm directory is placed before the existing `$PATH`, so the Linux Node comes ahead of the Windows entries when Claude Code starts in WSL.